`cost.amount` and `cost.list_amount` carry money as decimal strings measured in cents in every cost row from the Usage and Cost Analytics API, including its beta reports by claude.ai project and project tag for Claude Enterprise organizations. In the row below, the first value equals $864.00 USD and the second equals $960.00 USD.

```json
"cost": {
  "currency": "USD",
  "amount": "86400.000000",
  "list_amount": "96000.000000",
  "requests": 3120
}
```

One exclusion applies to both fields: on a seat-based Enterprise plan, usage that seats cover isn't counted in either of them.